The discover-brand skill in Tribe AI's Brand Voice plugin sorts connected platforms into two classes. Document platforms are Notion, Confluence, Google Drive, Box and Microsoft 365 (SharePoint/OneDrive), where brand guidelines, style guides, templates and decks live. Supplementary platforms are Slack, Gong, Granola and Figma, which the skill calls valuable for patterns but not where brand documents are stored.